Suppose a consultant who has signed a contributor agreement wants to share a draft in a project discussion without having it treated as licensed material. The Individual Contributor License Agreement (CLA) v2.2 for Anthropic's Claude for Financial Advisors project defines "submitted" broadly: any form of electronic, verbal, or written communication sent to Anthropic or its representatives. That includes, but is not limited to, communication on electronic mailing lists, source code control systems, and issue tracking systems managed by or on behalf of Anthropic for the purpose of discussing and improving the Work, meaning the products Anthropic owns or manages. There is one exclusion. Communication that the Contributor conspicuously marks or otherwise designates in writing as "Not a Contribution" is left out, so the consultant would put those words plainly on the draft.